**`workspaces.type` set to `all` on a telemetry destination**

`workspaces.type` with the value `all` marks a Claude API telemetry destination that has no workspace list. Since there is nothing to add an entry to, the Add a Telemetry Destination Workspace endpoint (`POST /v1/organizations/telemetry_destinations/{destination_id}/workspaces/{workspace_id}`) returns 400 for it. Changing which workspaces such a destination covers is done by updating the destination's `workspaces` instead.